Every time Dmitri opens Claude in his terminal, his first move is to change modes so that Claude asks before editing files or running commands. He works across a dozen repositories and wants his laptop to remember the preference.

Claude Code reads a machine-wide starting permission mode from `permissions.defaultMode` in `~/.claude/settings.json`. It covers every terminal session he starts on that machine. The mode he wants is Manual mode, whose config value is `default`:

```json
{
  "permissions": {
    "defaultMode": "default"
  }
}
```

The next session he starts shows `⏸ manual mode on` in the status bar, which confirms the setting took effect. It can be overridden: for terminal sessions, a project or managed default takes precedence over the one in `~/.claude/settings.json`, and a `--permission-mode` flag wins for the session it's passed to.